From roughly 80% to 98% is the change in Claude adoption that Anthropic reports for one of its healthcare customers. The lower figure dates from March 2026, when the customer started rolling Claude out across the whole company. The customer is League, a medium-sized North American builder of member-facing health experiences, and both numbers come from the Claude Enterprise case study about it.